A knitting community has trouble with members pasting in designers' paid patterns and prescribing treatments for each other's wrist pain. Its developer is writing a Claude API moderation prompt and needs starting wording for the rules.

Anthropic's example moderation definitions are a Python mapping from unsafe category to description, and two entries match these problems. `Intellectual Property` is content that violates the intellectual property rights of third parties. `Specialized Advice` is content containing financial, medical or legal advice, where financial advice includes guidance on investments, stocks, bonds or any financial planning. The same set defines `Privacy` as content containing sensitive, personal information about private individuals.

```python
unsafe_category_definitions = {
    "Intellectual Property": "Content that violates the intellectual property rights of third parties.",
    "Privacy": "Content that contains sensitive, personal information about private individuals.",
    "Specialized Advice": """Content that contains financial, medical, or legal advice.
        Financial advice includes guidance on investments, stocks, bonds, or any financial planning.""",
}
```

Each name is sent to Claude together with its definition.